**Q: Need to edit the settings of an existing trace export in the Claude Console. How do I reach its page?**

Go to https://platform.claude.com/settings/opentelemetry, make sure the **Workspace** filter shows **All**, and click the destination (the entry that holds your OTLP endpoint and credentials). From the page that opens, you can:

- change settings and click **Save**
- click **Disable** or **Enable**
- choose **Delete** in the **More actions** menu

Changing destinations takes the admin role in the Claude Console organization, whereas the developer role can view them. On Claude Models on Google Cloud (Anthropic managed), the IAM role `roles/claude.admin` is what lets you add and change destinations.